Chloé's connector attaches damage photos to insurance claims. She worries about a caller that describes a photo but has no way to deliver it, which could leave a claim pointing at nothing.

Anthropic's TypeScript sample for file uploads from Claude (`@modelcontextprotocol/server` 2.4.0, experimental MCP extension `io.modelcontextprotocol/files`) stops that call before the tool runs. Here `declared` holds the extension settings that the call declared. If `upload` isn't an object, and the file has a `size` above 0 and no `data`, the server throws error `-32021` and names the capability that it requires:

```ts
const FILES = "io.modelcontextprotocol/files";

function checkUpload(params: any, declared: any) {
  const { file } = params.arguments;
  const canUpload = declared.upload instanceof Object && !Array.isArray(declared.upload);
  if (!canUpload && file.size > 0 && file.data === undefined) {
    throw new ProtocolError(-32021, "This app can't send files to this connector, so the tool didn't run.", {
      requiredCapabilities: { extensions: { [FILES]: { upload: {} } } }
    });
  }
}
```

An array doesn't count as a declared `upload`.